`claude plugin eval`, a Claude Code command, was changed in version 2.1.327 to keep its deny rules over a plugin's permission hook and to flag calls the hook let through. That release also trimmed MCP server logs: for elicitation requests and hook answers, the logs record the mode, the action and the field names, not the full contents.